A developer's research agent runs long loops on the Claude API, and old tool results pile up in the conversation. To save tokens, he writes a helper that deletes earlier results before each request, and he also plans to trim the tool list.

Both ideas trigger a required check. Any Claude API cost-optimization plan with a lever (a cost-reducing technique) that edits conversation history, `system` or `tools` must be checked against Anthropic's Preserved thinking page, which governs which history edits are valid.

The risk is concrete for his helper: on models that run the preserved-thinking check, a client-side edit of earlier turns invalidates later thinking. Every edit also breaks the prompt cache from that point. Server-side context editing or compaction is the other option for bulky results in a long loop.